String or object? A request that starts a Claude Managed Agents session (beta `managed-agents-2026-04-01`) can identify its agent either way. With only the ID to state, the string is enough: `"agent": "agent_abc123"`. To state a version number as well, the value becomes an object: `"agent": {"type": "agent", "id": "agent_abc123", "version": 1}`. Either value goes in the `agent` field of the `POST /v1/sessions` body, and the agent it names has to be created beforehand.